Each morning, an event planner's script asks Claude about conditions in the cities hosting outdoor concerts. The message adds cities as afterthoughts, and the forecasts tend to come back one turn at a time. The system prompt is shared with other jobs, so the developer would rather leave it alone.

Parallel tool use, where Claude issues several tool calls in one Claude API response, can be encouraged from inside a single user message. Rewording the request is the whole change. A message such as "What's the weather in Paris? Also check London." becomes:

```text
Check the weather in Paris and London simultaneously.
```

The request can also name the behavior outright:

```text
Please use parallel tool calls to get the weather for Paris, London, and Tokyo at the same time.
```

Either wording makes parallel calls more likely for that request.